**Generated and hand-written code in the Anthropic TypeScript SDK**

The GitHub repository anthropics/anthropic-sdk-typescript contains `@anthropic-ai/sdk`, the official TypeScript SDK for the Claude API. Its code has two origins. A generator produces the base layer, and hand-written helpers, streams, tool runners, credentials and middleware sit on top of it. Clients for other platforms live in `packages/{aws,bedrock,foundry,google-cloud,vertex}-sdk`, and they are released as separate packages.

Four directories are entirely hand-written, and the generator never touches them: `src/lib/`, `src/helpers/`, `src/tools/` and `examples/`. The boundary can also run through a single file. In `src/resources/beta/messages/messages.ts`, the methods `stream()`, `parse()` and `toolRunner()` are hand-written. Under `packages/`, the generator writes each package's `src/`, most of its tests, its `package.json` and its build files, which are `build`, `tsc-multi.json`, the `tsconfig*.json` files, `vitest.config.mts` and `tests/vitest-globals.d.ts`.

The contributor guide, CLAUDE.md, is split in the same way. It gives context to human and AI contributors, and the generator writes all of it except the part headed "This repository's own rules". That part holds the rules about hand-written code. A change anywhere else in the file belongs in the generator.

Two kinds of code need upkeep by hand. Some hand-written union types shadow generated ones, and `TracksToolInput` is one of them. When the spec adds a member, the hand-written union has to be updated. Vendored code sits under `src/_vendor/`, where each `src/_vendor/<name>/README.md` says where the code came from and what changed locally.